**How much does telling a Claude research agent the time actually save?**

*Before I wire this in, I'd like numbers. What did it gain and what did it cost?*

Anthropic tested it on DRACO, a deep research benchmark of 100 tasks across 10 domains, scored from 0 to 100 against expert-written rubrics. The subject was a single Claude Opus 5.5 agent on the Claude API at `medium` effort, which is that model's default. Two things were added: a sentence saying time matters and an elapsed-seconds clock before each request.

On the typical task (the median of the per-task ratios), time fell 47% and cost fell 60%. Average cost per task went from $1.13 USD to $0.44 USD. The price was quality: the score came out 4.1 points lower, with a 95% interval of 2.9 to 5.2 points lower.